**Why is there an `if entry.models` check in the Python loop for listing rate limits? Isn't every entry about models?**

Some entries aren't. The Rate Limits API in Claude's Admin API also returns groups for other resources, and only `model_group` entries have a list in `models`. The group for the Message Batches API looks like this in Anthropic's example response:

```json
{
  "group": { "type": "batch", "id": "rlg_01Wn3pBz6kCg9vHtQ7mLxD5a" },
  "models": null,
  "limits": [{ "type": "enqueued_batch_requests", "value": 500000 }]
}
```

It has `"models": null`, it carries no `display_name`, and its only limiter is `enqueued_batch_requests`. With no list to join, the Python SDK code tests the field first:

```python
models = f" ({', '.join(entry.models)})" if entry.models else ""
```